Nightly fare reconciliation at a travel agency takes several minutes, and the agency's booking assistant starts it through a custom tool. The developer wants Claude to pause when nothing else is left to do, and had planned to invent a homemade "sleep" tool for that.

Async tools on the Claude Messages API already include such a tool. The request's `tools` array declares it next to the custom tools:

```json
"tools": [
  {
    "name": "reconcile_fares",
    "description": "Reconcile the day's fares. A run takes minutes.",
    "input_schema": { "type": "object", "properties": { "date": { "type": "string" } }, "required": ["date"] }
  },
  { "type": "wait_20261101", "name": "wait" }
]
```

The wait tool's entry is just the `type` `wait_20261101` and the `name` `wait`. Claude calls it when it has nothing to do or say until a result arrives, and the application answers that call, so the waiting happens on the application's side.

No beta header of its own is needed. Claude Opus 4.8 and newer models, such as `claude-opus-5-6`, support it; on an older model, a request containing the wait tool returns a 400 error.